**Acme's engineers each have their own profile in our app. My plan was to link every one of those profiles to Acme's Claude organization so Acme gets the bill. Will that work?**

It won't. With Linked billing, a beta feature of Claude Platform that bills Claude API requests to a customer's Claude organization, an organization can be linked by only one of your user profiles. A second engineer's profile can't be linked to Acme's organization alongside the first.

Anthropic's recommendation for products that already keep a profile per person is to create one additional user profile that stands for the customer's organization. Send Acme's approver, someone with the Admin or Billing role in that organization, to approve for that new profile.